**Q: Reviewer left comments on a PR that Claude Code made last week. How do I get back to that session?**

Start Claude Code with the `--from-pr` flag and your pull request number:

```bash
claude --from-pr 1234
```

Replace `1234` with the actual PR number. This opens the session picker, filtered so that it lists only the sessions linked to that pull request, and you choose the one to continue.

If you have the link handy rather than the number, there is a second way: open the `/resume` picker and paste the PR's URL into its search. Either method finds the session tied to the pull request.